A nonprofit's communications coordinator, Amara, has logos, two font families, a brand guide, and a few good donor decks scattered across her drive. She wants Claude to follow that brand but has no wish to write configuration files.

The **draft-design-system** skill in Claude Desktop on third-party (3P) does the writing. A design system is a folder of plain files that Claude uses for brand colors, type, logos, and rules, and it requires version 5.11492.0 or later. Amara puts the logos, fonts, guidelines, and any decks or code that show the brand well into one folder. She starts a conversation from the home screen, adds the folder with **Project or folder**, types `/`, chooses **draft-design-system**, and describes what she wants, such as "Draft a design system from the files in this folder."

Claude writes the result as a new folder and tells her what it assumed and what's missing.